**Do we pay extra to pull Claude Code metrics?**

*I'm budgeting for an internal reporting tool and figured the Claude Code Analytics API would be a paid add-on. What does it cost, and is there anything we have to have in place first?*

You can leave it out of the budget if you're a Claude Console organization on the Claude API, because for those organizations the Claude Code Analytics API is free.

There is one prerequisite: your organization needs access to the Admin API, which the Claude Code Analytics API is part of. With that access in place, an organization admin creates a Console Admin API key in the Claude Console, and your tool uses that key to fetch the daily per-user Claude Code metrics, such as sessions, commits, and pull requests.